An online course platform generates quiz questions for many lessons at once. The developer's PHP code treats every returned item as a finished quiz, and his dashboard has no way to show which lessons did not get one. With the Message Batches API in the Claude API, which takes many message requests as one batch, each result entry states its own outcome. In the PHP SDK, `$entry->result->type` is one of four values: `'succeeded'`, `'errored'`, `'canceled'` or `'expired'`.

He can sort lessons by that value while iterating:

```php
$byType = ['succeeded' => [], 'errored' => [], 'canceled' => [], 'expired' => []];

foreach ($client->messages->batches->resultsStream($batch->id) as $entry) {
    $byType[$entry->result->type][] = $entry->customID;
}
```

The `customID` is the label he gave each lesson's request, so the four lists tell him where every lesson stands.